An admin who wants Claude available in Google Docs, Sheets, and Slides across a domain, or only for selected groups, can deploy it from the Google Admin console. Individuals install from the Google Workspace Marketplace and then launch it inside a file via Extensions > Claude > Open Claude. The add-on in question is Anthropic's Claude for Google Workspace, in beta as of October 6, 2026.